Two conditions apply before your systems can manage the GitHub repositories that a Claude Tag Bundle lets Claude use from Slack. The organization must be a Claude Enterprise organization, since the Claude Tag API is offered to no others. The feature is also in beta, and the beta header that goes with it is `experimental-claude-tag-2026-10-21`.